**Q: I got `stop_reason: "refusal"` back from Claude Haiku 5.5. Will the API retry it on another model for me?**

No. Server-side fallback isn't available for Claude Haiku 5.5, so dealing with the refusal falls to your client. That stop reason means safety classifiers declined the request, something that is new compared with Claude Haiku 4.5. Add a branch in your code that checks for `stop_reason: "refusal"` and decides what your application does next, instead of treating the response as an ordinary answer. Review your prompts as well: if they contain instructions asking the model to write out its reasoning, remove those instructions when targeting Claude Haiku 5.5.